# Reading a job log: four Claude Tag removals that failed

A scheduled job sent removal requests to the Claude Tag API (beta, for Claude Enterprise organizations only) and wrote its own summary:

```text
A  remove  503
B  remove  400  slack_channel_enabled
C  remove  400  (no error_code)
D  remove  400  (no error_code)
```

All four are still set up, because none of these results removes anything.

**Line A.** The API needed certain settings to determine whether Claude is on and couldn't read them. The job should resend the request. The channel has several plugins, skills and channel managers, but those never stop a removal.

**Line B.** Claude is on, either by the channel's own setting or by one it inherits. The fix is to turn Claude off on this channel itself, not its workspace, and then remove it.

**Lines C and D.** A `400` without an `error_code` has two possible causes, and both hold for every organization regardless of whether Claude is on or off. Turning Claude off therefore doesn't help.

- C has a restricted runner pool, one of the settings that an organization owner manages in claude.ai. An organization owner has to be asked to remove it there.
- D's error message identifies a group direct message, so the job should skip it.

For D, which is already set up, little else can be changed. Settings sent in a setup request or an update get `400`, and so does attaching a Claude Tag Bundle. Detaching a Bundle that a person attached is allowed, and a setup request with no settings object returns `200`, as a read would.